An MCP tunnel install that never needed an allowlist entry during the research preview may need one after migrating. The token of a research preview tunnel works from any location as far as the Claude Enterprise organization's IP allowlist is concerned. That changes once the install uses the other kind of credential, the connect token. The IP allowlist does apply to connect tokens, which means an entry is required for an install that uses one.